**Worked example: an interrupted ip-legal setup**

Suppose an in-house IP lawyer runs `/ip-legal:cold-start-interview`, the setup skill of the ip-legal plugin in Anthropic's claude-for-legal repository. The scenario is illustrative and follows what the skill's script instructs Claude to do.

A question comes up about the escalation matrix. The script assumes material like this, along with playbooks, style guides, company descriptions, jurisdiction lists and matter portfolios, is already written down. Since the answer would exceed a sentence, the request is "Paste a link or a doc, or give me the short version," and the lawyer pastes a playbook.

Later the lawyer states a threshold from memory that doesn't match Claude's understanding. User-stated legal facts (citations, statute numbers, case names, deadlines, thresholds, jurisdictions, registration numbers) are to be sanity-checked before being saved, where checking is possible, because an error in `CLAUDE.md` carries into every future output. The scripted form of the query is: "You said the threshold is X; my understanding is Y — can you confirm which goes in the profile? `[premise flagged — verify]`"

The lawyer has to leave and says "let me come back to this", which works like "pause" or "stop". A partial configuration goes to `~/.claude/plugins/config/claude-for-legal/ip-legal/CLAUDE.md`, headed by:

```
<!-- SETUP PAUSED AT: [section name] — run /ip-legal:cold-start-interview to resume -->
```

Unanswered fields carry `[PENDING]`, which is a different marker from `[PLACEHOLDER]`.

On the next run of the command, the paused file is detected. The greeting confirms that earlier answers are saved and offers to continue from that point or start over. The escalation matrix question, already answered, is not to be repeated.